Resuming or continuing a Claude Agent SDK session from a `SessionStore` has to happen from a working directory matching the original run's, and this holds when the second run is on a different host. The reason lies in how stored transcripts are addressed. Each one is filed under a `SessionKey`, and one component of that key is an encoding of the directory the agent ran in: `projectKey` in TypeScript, `project_key` in Python. An exception exists for TypeScript queries on v0.3.234 or later that key entries by `CLAUDE_CODE_PROJECT_DIR_NAME`.